A logistics coordinator used to have Claude crunch delivery figures in the chat, and now she needs a spreadsheet she can download and send to her manager. She also worries about losing what she had. Anthropic's update of November 5, 2025 speaks to both points. It said that the Claude.ai analysis tool, which let Claude write and run JavaScript, was being replaced by code execution. According to Anthropic, code execution can run all the same analysis as the older tool. It can also generate downloadable files, with spreadsheets, CSVs and reports named as examples, create visualizations, and handle complex multi-step workflows. By Anthropic's account, the coordinator keeps her analysis and gains the file she wants to send.